**How the scrape loop runs, and where state indexes resisted it**

The healthcare plugin in Anthropic's anthropics/healthcare repository has a fraud-detection skill, and its file `state-policy/STATES.md` is a one-row-per-state checklist for scraping Medicaid policy. The loop it describes has five steps, listed here with obstacles that the checklist's notes record.

1. **Pick the first row marked `[ ]`.**
2. **Discover the state's index URL.** Wisconsin's ForwardHealth Online Handbook has no static index, because it is a portal app with an AMA license click-through. Its per-section archival PDFs at `/kw/pdf/<slug>.pdf` can still be fetched with the command-line tool curl and no login.
3. **Scrape the policy-PDF links in Chrome.** Pennsylvania's index link list was broken on the new pa.gov site, so the PROMISe handbooks and per-provider-type billing-guide PDFs were found through `site:` search. New Jersey places its NJMMIS Billing Supplements behind an ASP.NET dropdown postback for 28 provider types, yet curl fetches the PDFs at `?document=<file>.pdf`. New Jersey's true manuals, N.J.A.C. 10:49+, are HTML-only on LexisNexis.
4. **Write `<state>.json`,** the fetch-reference source entry.
5. **Flip the row to `[x]`.**

Three more states are marked as needing a browser. Georgia's GAMMIS portal serves about 70 Part II manuals through a category select and a `__doPostBack` download on each row, with no static URLs. Colorado's HCPF billing manuals are about 40 slugs of HTML pages rather than PDFs, and curl receives 403 errors site-wide. Minnesota's MHCP Provider Manual has about 55 HTML sections and no PDFs, and a Radware bot manager stops curl.